The Coinbase connector for Claude lists 14 tools in the Claude marketplace on claude.com. Among them are `coinbase_balance`, `coinbase_fees` and `coinbase_agent_controls_get`. The other eleven are three order tools, two portfolio tools, and six product and market data tools. Balances and fees are two of the things that the connector lets users check in their Coinbase account, with read-only access.